Comparing Claude models on an eval before checking the prompt cache or auditing a dated prompt produces results that may have to be thrown away. An invalidated cache distorts the cost figures, and dated prompt content or legacy request parameters corrupt later comparisons. Doing those checks afterward cannot rescue the work already performed, which has been either spoiled or wasted. Avoiding this outcome is the purpose of the fixed search order in an eval-driven cost-reduction search.